On the Claude API, the Messages API runs keep-tail compaction in beta, behind the header `compact-2026-09-04`. The technique condenses older turns into a summary and resends recent turns verbatim. Supported models by family:

- Fable: Claude Fable 5.2, 5.1 and 5
- Mythos: Claude Mythos 5.2, 5.1, 5 and Claude Mythos Preview
- Opus: Claude Opus 5.6, 5.5, 5, 4.8, 4.7 and 4.6
- Sonnet: Claude Sonnet 5.6, 5.5, 5 and 4.6
- Haiku: Claude Haiku 5.5